A municipal library's catalog-cleanup agent used Claude Sonnet 4.6 for the edits and got its plans from Claude Opus 4.6. After the developer upgraded only the editing model to Claude Sonnet 5, every request began failing.

The setup is the advisor tool (beta, type `advisor_20260301`): an executor model does the work and consults an advisor model named in the tool definition. The 4.6-generation advisors cover few executors. Claude Opus 4.6 (`claude-opus-4-6`) advises only Claude Opus 4.6, Claude Sonnet 4.6 and Claude Haiku 4.5. Claude Sonnet 4.6 (`claude-sonnet-4-6`) advises only Claude Sonnet 4.6 and Claude Haiku 4.5.

Claude Sonnet 5 is on neither list, so the pair produces a `400 invalid_request_error`. Changing the tool's `model` to an advisor that Sonnet 5 accepts, such as `claude-opus-4-8` or `claude-opus-5-5`, makes the pair valid.